Extraction, the stage where Claude turns a piece of content into typed fields, is the only nondeterministic stage of the pipeline in the Claude Cookbook guide "Content policy enforcement with Claude". Measuring the whole pipeline against labeled samples is therefore really an extraction eval. In production, the guide directs tuning effort to three things: field descriptions, judge instructions (the prose that defines model-judged fields) and image quality.